Devon, an independent consultant, made a Claude Code plugin for drafting grant budgets. Most of the nonprofit staff who'd benefit work on claude.ai or in Cowork, and he wants his improvements to reach them without anyone running update commands.

Anthropic's directory is the route for that audience. To submit, he needs two things: a GitHub repository that holds the plugin, and a paid claude.ai plan to submit from.

People then add the plugin on claude.ai or in Cowork. Through account sync, it also loads in their Claude Code sessions, so users who work in a terminal are covered too. Updates are automatic on this route, with one condition: users receive a new version after the version Devon pushes has been published, so a push does not by itself mean the change is already in their hands.